**MCP servers: what they add to an AI application**

Model Context Protocol (MCP) servers extend what an AI application can do by giving it secure, controlled access to local resources and tools. Claude Desktop is one application that connects to local MCP servers, but it is only one of many clients that support the protocol. The concepts involved in connecting a local MCP server in Claude Desktop apply broadly to other MCP-compatible clients as well, across different platforms and applications.